**A teammate told me to "stratify" the sample before reviewing our Claude API eval cases by hand. What do I stratify on, and what if there's nothing to use?**

Use `tags[0]`, the first tag on each case, when that field exists. Stratifying means drawing the sample across the different values of that tag so that one group doesn't fill it. When the cases have no `tags[0]`, draw uniformly at random instead. Either way the sample should hold twenty to fifty cases. This is tier 2 of a case-set audit, the close read, and the per-case checks are applied to the sampled cases. One such check asks whether two independent domain experts would agree on pass or fail for the same output.